**I'm new to DOCA and need to rename a command-line option in one of the sample programs. Does Claude's NVIDIA DOCA plugin have anything for that?**

The skill for that job is `doca-argp`. According to the NVIDIA DOCA plugin's listing in the Claude marketplace, it is intended for hands-on CLI work with the DOCA Arg Parser, on either a shipped sample or a new app that uses DOCA. Adding, removing, and renaming flags are all named as uses, so renaming an option in a sample fits. The skill also covers wiring up the parser in a sequence that begins this way:

```
doca_argp_init → register params → doca_argp_start
```

In that order, `doca_argp_init` comes first, the parameters are registered next, and `doca_argp_start` follows.